Suppose the OAuth server behind a credential in a Claude Managed Agents vault answers a refresh attempt with an irrecoverable error, or the refresh token turns out to be invalid. The `mcp_oauth` credential then cannot be refreshed. To learn about this without polling, subscribe a webhook endpoint (beta, on the Claude API or Claude Platform on AWS) to `vault_credential.refresh_failed`.